A Slack channel that has not been set up for Claude Tag cannot be brought in by attaching a Bundle (a named set of access to a team's tools), because the attach operation never sets a channel up. Setup has to come first. Until a channel or workspace is set up, it has no ID in the Claude Tag API, the beta interface available to Claude Enterprise organizations.